Sofia's team at a retailer has Claude Code send event notifications to an internal web service. The office network goes through a company proxy, and the team keeps the Bash sandbox turned on. Before rolling out an update, she wants to know whether that setup needs attention.

It does. Those notifications are HTTP hooks, and Claude Code 2.1.339 changed how HTTP hooks are sent behind a company proxy when the Bash sandbox is on. The step to take is to list each hook's host in this setting:

```
sandbox.network.allowedDomains
```

The release made a matching change for self-hosted runners that use the `--proxy-authorization-*` flags with the Bash sandbox on, and the instruction there is the same. Sofia goes through her hooks, notes the host each one calls, and adds every host to that list.